**Q: I need fixtures for my tests. How do chat retention, redaction, and IP ranges actually look in the Compliance API's effective organization settings JSON?**

Each one is a row in the `settings` array. These three show a fixed 90-day chat retention period, content redaction switched on, and two IP ranges:

```json
[
  {
    "name": "data_retention_periods",
    "type": "data_retention",
    "value": {"chat": {"type": "fixed", "timescale": "day", "duration": 90}}
  },
  {"name": "content_redaction_enabled", "type": "boolean", "value": true},
  {
    "name": "ip_allowlist_ip_ranges",
    "type": "string_list",
    "value": ["10.0.0.0/8", "203.0.113.0/24"]
  }
]
```

Retention is the nested case: under `chat`, the 90 days are written as `duration` 90 with a `timescale` of `day`. Redaction is a plain `boolean`, and the ranges form a `string_list`. Rows vary by organization, so a real response may not contain all three.